**`/cd` in Claude Code 2.1.246**

The `/cd` command moves a Claude Code session to another directory. Version 2.1.246 improved it so that the new directory's configuration takes effect right after the move. This covers project settings, hooks, `.mcp.json` servers, skills and agents. Servers from `.mcp.json` still go through the usual approval prompt. Before the change, these items took effect on `--resume`.